**I maintain a Go service pinned to a Claude model older than the 4.6 generation. How do I turn on reasoning there, and what limits apply?**

Older Claude models use budget-based thinking, where you supply a token budget for the model's reasoning. In the Anthropic Go SDK, set `Thinking` in `MessageNewParams` to `anthropic.ThinkingConfigParamOfEnabled(N)`. The budget N must be at least 1024, and it must be less than `MaxTokens`.

```go
// in anthropic.MessageNewParams:
MaxTokens: 16000,
Thinking:  anthropic.ThinkingConfigParamOfEnabled(1024),
```

This example uses the minimum budget. With `MaxTokens` at 16000, a budget of 16000 would break the second rule. Revisit the setting when you upgrade: the helper is deprecated on Opus 4.6 and Sonnet 4.6, and it returns a 400 on Fable 5/5.1/5.2, Mythos 5/5.1/5.2, Opus 4.7+ and Sonnet 5+.